An associate at a mid-size advisory firm has asked Claude to fill the firm's PowerPoint template with figures from an Excel model. The slides have been rendered, checked and fixed, and she wants to know whether any step remains before the file comes back to her.

One does. The pitch-deck skill in the Pitch Agent plugin of Anthropic's financial-services GitHub repository lays out a five-phase template population workflow, and its last phase is Phase 5, Final Verification. In that phase Claude is told to run through the skill's Final Quality Checklist before delivering the deck. It follows Phase 4, the validate-and-fix loop, as the progress tracker shows:

```
- [ ] Phase 4: Validate → Fix → Repeat until clean
- [ ] Phase 5: Final verification
```

A clean result from the validation loop therefore leads into the checklist, and delivery comes after that.